A new Code session in Claude Desktop on third-party (3P) can fetch a page from a host that the administrator never listed, and Claude Code won't ask the user first. New sessions start in Auto mode by default, and that mode, like bypass permissions mode, doesn't prompt for the fetch. The egress allowlist `allowedEgressHosts` doesn't stop it either. What the key does is create one Claude Code `WebFetch` allow rule per listed host, skipping entries that are for Web Fetch alone.